**Approvals for scheduled tasks moved to the Claude Enterprise cloud**

A scheduled task that Claude Desktop moved to the Claude Enterprise cloud doesn't pause for approval on most file work. In the task's folders, a run reads files, changes them and runs commands on them with nobody's sign-off, and the task's permission mode makes no difference to this. Deletion is the exception: a run removes files in those folders only once a person has approved it.